**Does it matter who writes the summary, the Claude API or my code, if I want recent reasoning to carry on?**

It matters a great deal. Claude models with preserved thinking, `claude-fable-5-1` for example, run a prefix check: they compare earlier thinking blocks with the conversation that produced them. A summary replaces part of that conversation, and the check accepts the replacement when the API wrote the summary through compaction. That's why thinking in kept turns (the turns after the compaction block) can stay valid, provided the other conditions hold, such as unchanged `system` and `tools`. A summary written by your own code gets no such acceptance, and the thinking in turns kept after it fails the check. To keep that thinking, use API compaction, currently in beta with the `compact-2026-09-04` header.